**We have a dozen MCP servers configured. Do I really have to deny each tool by name in Claude Code, or is there a wildcard?**

Wildcards work. In `permissions.deny`, the setting that lists blocked tool uses, a tool name can be a glob pattern. Writing `"mcp__*"` blocks all MCP tools at once, and `"*"` blocks every tool.

```json
{
  "permissions": {
    "deny": ["mcp__*"]
  }
}
```

One tool gets special handling. Claude Code disregards a deny rule aimed at the `EndConversation` tool for as long as Claude still has any other tool available, so denying that tool alone has no effect while others remain usable.